A biology quiz grader on Claude Opus 4.5 gets one-letter answers by ending the conversation with the assistant text `The answer is (` and setting `max_tokens` to `1`. That trailing `assistant` message is a prefill, and Claude Opus 5.6, the team's new model, rejects it with a 400 error.

The migration takes four steps. Change the model and delete the `assistant` message. Request only the answer's letter in the system prompt. Raise `max_tokens` to cover the whole response, since thinking is always on for Claude Opus 5.6 and its tokens count. Finally, read the letter from the `text` block without joining it to the old prefill. In Python:

```python
import anthropic

message = anthropic.Anthropic().messages.create(
    model="claude-opus-5-6",
    max_tokens=1024,
    system="Reply with only the letter of the answer.",
    messages=[{"role": "user", "content": "What is Latin for ant? (A) Apoidea, (B) Rhopalocera, (C) Formicidae"}],
)
print(next(block.text for block in message.content if block.type == "text"))
```